Rafael runs a small QA team at an online furniture shop. He has one automation engineer for the next quarter and hundreds of checks that people still click through by hand. He has to choose which ones to hand over first, and all of them are stored as manual cases in Qase.

The Quality Supervisor plugin in the Claude marketplace has a component for this choice, `prioritizing-automation-candidates`. The listing says it ranks a Qase project's manual test cases by how much manual QA time automating them would save. It also recommends the layer at which to automate each case: e2e (end-to-end), API, or unit. Rafael therefore gets two answers per case, its place in the order and the kind of automated test to write. He can start his engineer at the top of the ranking, where the saved manual time is largest.